**Q: I put an `Authorization` header in `inference_headers` for the Claude Office add-in. That overrides whatever the add-in normally sends, right?**

It doesn't. `inference_headers` is the manifest key for extra headers sent to your gateway, and the add-in treats its values as opaque, but some header names are reserved and get dropped silently. The reserved names are `Authorization`, `x-api-key`, `Content-Type`, `Host`, `Content-Length`, `User-Agent` and `Cookie`, along with any header matching `anthropic-*`, `x-amz-*` or `x-goog-*`. These carry the add-in's own authentication and protocol negotiation, which is why the add-in discards your versions. Because the drop is silent, nothing tells you it happened. A custom name such as `x-application-id` is not on the list and reaches the gateway.